Research Report Writer, a plugin in the Claude marketplace, has Claude work through several steps, according to its listing. Claude starts from links that the user provides or finds sources on its own. It then reads the text of the most important PDFs and web pages among them. The listing adds that Claude points out where those sources disagree and gives a list of what it could not read.